Exit code `108` from the `checkout` hook refuses a session in a Claude Code self-hosted environment (public beta, Team and Enterprise plans) without other runners trying it. It requires Claude Code v2.1.330 or later. The hook is the lifecycle script that replaces the runner's clone and fetch.

```bash
your-access-check || { echo "Request access first" >&2; exit 108; }
```

The session then fails with `A script of this self-hosted environment refused the session`. The user sees the tail of the hook's stderr, so no secrets belong there. A repository added mid-session skips the hook until the session resumes.